Marta runs the web side of a small furniture shop, and every Monday the owner wants to know which pages brought in visitors and which products sold. The numbers sit in Google BigQuery as GA4 export tables, Search Console data and order records, and she worries both about getting the queries wrong and about what they will cost to run.

The Claude marketplace lists a plugin aimed at this work, called Google BigQuery - Automations.app. Its listing describes four jobs: planning and reviewing GoogleSQL reporting, estimating query cost, auditing metadata, and building reliable GA4 export, Search Console and ecommerce reports. For Marta, that means she could use it to plan the weekly report's queries, have an existing GoogleSQL query reviewed, get a cost estimate for it, and build the traffic and sales reports her owner asks for.